A developer looking for material on Deepgram within Anthropic's collection of Claude code examples will find it under third_party/Deepgram in the anthropics/claude-cookbooks repository on GitHub. The folder's path marks it as third-party content, and its README introduces Deepgram, points to a transcription notebook and lists getting-started links. That README carries the heading "Deepgram <> Claude Cookbooks".